# Troubleshooting: every message fails behind an LLM gateway in Claude Desktop on 3P

**Symptom.** In Claude Desktop on 3P (a third-party deployment), each message that goes through your LLM gateway fails, or each message on a newer model such as Claude Sonnet 5.5 fails.

**Possible cause 1: the gateway refuses the tool-search shape.** MCP tool search loads MCP tool schemas on demand and adds experimental headers and fields to requests. Look at the status that the gateway returned. After HTTP 400 or 422, the session recovers by sending the request again without tool search. After any other status, HTTP 403 for example, each message fails.

**Possible cause 2: the gateway or provider refuses a newer `anthropic-beta` value.** From Claude Desktop 19.28495.1, sessions on newer models such as Claude Sonnet 5.5 send `per-turn-control-2026-07-01` unless `toolSearchEnabled` is `false`. They do so on most gateway deployments and also where tool search is off by default, so having no tool search doesn't rule this cause out. The same refusal rules cover that value, `thinking-token-count-2026-05-13` and `thinking-display-updates-2026-08-18`:

| Refusal | What the session does |
|---|---|
| HTTP 400 or 422 | Resends the request without that value |
| HTTP 403 whose error message names the value, in Claude Desktop 19.39161.0 or later | Resends the request without that value |
| Any other refusal | Fails each message on those models |

**Fix for both causes.**

1. Set `toolSearchEnabled` to `false`.
2. Have users quit and reopen Claude Desktop.

Both steps are needed, because messages keep failing until the key is set and the app has been reopened.